Twenty minutes of `grep` searches for "auth," "login" and "session" have given Oliver hundreds of matches and no answer. He is new to this service and does not know what the previous team named anything.

Claude Code suits this search because it explores files on its own, without being pointed at specific paths. Asking it is often faster than `grep` when the exact symbol or filename is unknown. With the repository open, Oliver types:

```
Where is user authentication handled? Show me the file and the key function.
```

The same ability helps with the wider picture of an unfamiliar project:

```
Give me a 5-bullet summary of what this codebase does and where the entry point is.
```

Neither prompt names a path. Claude finds and reads the relevant files itself.